**Can I reopen an async call after marking it completed?**

*Our deploy tool reported `"running"`, then `"completed"`. Ten minutes later a health check failed, and I want Claude to know. I sent one more `tool_result` with the same ID and got `was sent after the call ended`.*

The call can't be reopened. With async tools in the Claude Messages API, a final result closes the call. A result that follows a running result and then a final result triggers that 400 error, so remove it from the request.

Claude never receives the output that you drop. To deliver the health check news, return it from a later tool call, for example, a call to a tool that reports the deployment's status.